**Restored Claude for M365 chats and skills may not last**

A later Microsoft 365 update on Windows can move Office to yet another storage folder, hiding what an administrator just recovered for Claude for M365. Once the earlier store (the add-in's chat and skill databases) is swapped in, old skills and conversations show up again, with the exception that some conversations can remain unlisted in third-party platform deployments. The user should act at once: download a transcript of each conversation worth keeping, then open the **Skills** menu and, if it is available, apply **Save to claude.ai** to each uploaded skill.